**I'm new to the Slack plugin in anthropics/knowledge-work-plugins. If I run `draft-announcement` with just a topic, will it start writing right away, or will it ask me things first?**

Expect questions first. The `draft-announcement` command of the partner-built Slack plugin tells Claude to open with clarifying questions, and there are five of them:

- Which channel should the announcement be posted in?
- Who is the target audience?
- What is the key message or call to action?
- Is there a deadline or date to highlight?
- What tone is appropriate: formal, casual or urgent?

Claude is told to skip any question that the context you provided already answers. If your request names the channel and the deadline, for example, those two questions can be left out.